A solo developer is building a podcast-editing web app. He has sketched two controls, one for getting users in through their Claude account and one on the payments screen for connecting a Claude organization, and he was about to give each its own style. Claude Platform OAuth, currently a beta service, already supplies both. The sign-in button is for signing in with Claude, and the Linked billing button is for Linked billing.

Both buttons have the same design, so there is only one look to implement. Each is an `<a>` element with the class `claude-button`, styled by Anthropic's button CSS, with the Claude logo before the words. What differs is the text and the link: Anthropic's samples pair "Sign in with Claude" with `/auth/claude`, and "Link your Claude organization" with `/claude/billing/link`.